Same folder, same region, same values: those three conditions govern one way of repairing lost IAM roles on an Amazon S3 bucket used as customer-owned storage in the Enterprise Frontier Safeguards (EFS) beta. Under them, you repeat the apply command found at the top of the bucket's setup file, in its header. A missing folder means getting in touch with your Anthropic account team right away. This is the procedure for buckets set up with Terraform.